**The status stays `running` even though the interrupt was applied**

You sent `user.interrupt` to a Claude Managed Agents (beta) session and saw it appear on the stream, yet the expected `session.status_idle` hasn't followed. Check whether the agent has background work of a particular kind in progress. An interrupt ends none of it, and any piece that is actively running can keep the session from going idle. The work in question is the session's open workflow runs.